Anthropic's output-cap results, which show how a per-turn token limit affects an agent, rest on about 130 internal repository tasks. A plain API agent loop made one attempt per task, and safety refusals counted as failures. In the Claude Opus 5.5 and Claude Fable 5.2 runs, a turn that reached the cap ended its attempt. Two cautions apply when comparing those models: different versions of the grading code scored them, and their figures at 64,000 and 128,000 tokens are single runs.